Double the price, with no notice in `-p`, is what a Claude Code user on Google Cloud's Agent Platform can pay after version 2.1.354 because of a setting that Opus 5.5 ignored on that platform. In the `global`, `us` and `eu` regions, the setting now runs Opus 5.6 in fast mode. It is this entry in `--settings`:

```
"fastMode": true
```

In the terminal on Google Cloud's Agent Platform, version 2.1.354 also gave users a command that moves to Opus 5.6 wherever it can run fast, by changing `/fast` to do so.